The container-per-session setup of self-hosted Claude Managed Agents, in which you start one container for each session, moves files through a mount. You stage the session's files in a directory and mount that directory as the working directory, where the agent keeps its files. The files that result are collected once the container has exited. No API serves the working directory, so the mount is the way in.